**What speed-to-lead offers an owner tired of approving drafts**

When an owner asks the speed-to-lead skill in Anthropic's Small Business plugin to stop requesting approval, the skill tells Claude to say in one line what it can do instead and to keep presenting the batch of drafts. Speed comes from batch approval in the digest, the summary where the owner reviews inquiries and drafted replies. The skill's gotchas file states the position directly: "Batch approval in the digest is the speed lever. Sending unseen is not."